`tool.input` is an attribute on tool spans in Claude for M365 telemetry. It records what Claude passed to the tool, such as a drafted email, a script, or the words of a web search. The recorded value goes only up to the attribute size cap. A few kinds of tool call produce no tool span, so there is no `tool.input` attribute for them.